`sk-ant-oat01-` is the prefix of the short-lived Anthropic access token that an Azure workload receives through Workload Identity Federation (WIF). A workload with a managed identity gets a Microsoft Entra token and sends it to `POST /v1/oauth/token` on the Claude API. When the federation works, the response has status `200`. Its `access_token` field begins with `sk-ant-oat01-`, and its `expires_in` field is a number of seconds. Run the exchange from the Azure resource that holds the managed identity when you check a new setup.